**How `review-crew / people` decides who wrote a commit**

`review-crew / people`, the approval check in Anthropic's pr-review-crew quickstart, excludes approvals from people who wrote any of a pull request's commits. It learns who wrote a commit from that commit's author and committer as GitHub links them. The quickstart's CI README names two limits of this method: someone can pass as another person, and GitHub lists at most 250 commits.